**How to configure a Claude Code skill's frontmatter**

A Claude Code skill is packaged expertise with workflows, reference materials and best practices. The steps below follow the skills reference of the claude-automation-recommender skill in the claude-code-setup plugin.

1. Create the file `.claude/skills/<name>/SKILL.md` in the project.
2. Open it with YAML frontmatter, the block of settings between two `---` lines. The reference shows these fields together:

```yaml
---
name: skill-name
description: What this skill does and when to use it
disable-model-invocation: true  # Only user can invoke (for side effects)
user-invocable: false           # Only Claude can invoke (for background knowledge)
allowed-tools: Read, Grep, Glob # Restrict tool access
context: fork                   # Run in isolated subagent
agent: Explore                  # Which agent type when forked
---
```

3. Write `name`, then a `description` that says both what the skill does and when to use it.
4. Decide who may invoke the skill. With neither invocation field set, both the user and Claude can, which suits general-purpose skills. Add `disable-model-invocation: true` when the skill has side effects such as deploying or sending, so that only the user can start it. Add `user-invocable: false` when the skill holds background knowledge, so that only Claude can invoke it.
5. Limit tool access with `allowed-tools` if needed, as in `allowed-tools: Read, Grep, Glob`.
6. To run the skill in an isolated subagent, set `context: fork`. The `agent` field then picks which agent type is used when the skill is forked, for example `agent: Explore`.